**Does Zero Data Retention cover Claude Managed Agents? I figured session transcripts disappear once the run finishes.**

They don't disappear. A session in Claude Managed Agents (beta) is a stateful resource: an agent instance in an environment that keeps its conversation history. Its transcript stays stored until you delete it, so finishing the work doesn't remove it.

As for Zero Data Retention (ZDR), Claude Managed Agents is not eligible. One exception exists, which is self-hosted Managed Agents under Legacy ZDR. Both parts of that exception matter: it is stated for the self-hosted form and for Legacy ZDR together. Outside that case, treat Managed Agents as not ZDR-eligible.